While building a shared HTTP wrapper for an insurance company's internal tools, Daniel reaches the call that reads an agent's configuration from Amazon Bedrock. He needs to know which Anthropic-specific headers the wrapper should be able to attach.

The Get Agent (Amazon Bedrock) endpoint, `GET /anthropic/v1/agents/{agent_id}` in the Claude API beta, accepts two optional headers. The first, `anthropic-version`, is a string. The second, `anthropic-beta`, is an array of `AnthropicBeta` values. Although both are marked optional, Anthropic's example request for retrieving a Managed Agents agent sends both of them:

```
anthropic-version: 2026-10-21
anthropic-beta: managed-agents-2026-04-01
```

Daniel models the version header as a single string and the beta header as a list, and he uses these two values as his defaults. The example also authenticates with AWS SigV4 signing, which his wrapper handles separately from these headers.